**Q: I'm new to the regulatory-legal plugin from claude-for-legal. Once `/regulatory-legal:policy-diff` has matched a requirement to one of our policies, what does the comparison look like?**

A: The `policy-diff` skill has Claude read the policy and write one block per direct hit (the policy explicitly covers the topic) or indirect hit (it covers a related topic). The template is:

```markdown
### Requirement [N]: [name]

**New rule requires:** [requirement]

**Our policy ([name], last updated [date]) says:**
> "[relevant excerpt]"

**Gap:** [None — policy already covers this | Partial — policy addresses X but not Y | Full — policy contradicts or doesn't address]

**Change needed:** [specific — "add a paragraph on X" not "update the policy"]

**Policy owner:** [from index]
```

You see the rule's demand next to a quoted excerpt of your policy, with the policy's name and last-updated date, then the gap, the change needed, and the owner listed in the policy library index.